The backlog of a climbing gym's member app holds a ticket that nobody wants: "Build the go-between that connects to the booking vendor's tool server, fetches its tools and relays calls for Claude." The vendor's server is remote and speaks the Model Context Protocol (MCP).

That ticket can be closed unbuilt. The MCP connector, a beta feature of the Claude API, lets the Messages API connect to remote MCP servers itself, so the gym writes no MCP client. A request lists the server in `mcp_servers`, adds a matching `mcp_toolset` entry to `tools`, and Claude can then use the vendor's tools.

One limit needs checking first. Of everything in the MCP specification, the connector currently supports tool calls only. Class lookups and reservations exposed as tools come through, but any other MCP feature of the vendor's server does not.